**Q: Need a minimal Python snippet: Claude Haiku 4.5 reasons first, and I keep reasoning and reply in separate outputs.**

Pass a `thinking` argument to `client.messages.create` in the Anthropic Python SDK, then branch on each content block's type. This uses extended thinking, the deprecated fixed-budget mode that Claude Haiku 4.5 accepts.

```python
import anthropic

client = anthropic.Anthropic()

response = client.messages.create(
    model="claude-haiku-4-5",
    max_tokens=16000,
    thinking={"type": "enabled", "budget_tokens": 10000},
    messages=[{"role": "user", "content": "Is 391 prime?"}],
)

for block in response.content:
    match block.type:
        case "thinking":
            print(f"Thinking: {block.thinking}\n")
        case "text":
            print(f"Answer: {block.text}")
```

Thinking blocks hold their content in `block.thinking`, and text blocks hold theirs in `block.text`. The 10,000-token budget meets the 1,024 minimum and stays under `max_tokens`, as required. Claude 4.7 and later models answer this request shape with a 400 error.